**Design note: who controls what in Claude Tag**

Control of Claude Tag, which is Claude working in a team's Slack channels, is spread across several roles and pages in claude.ai and Slack.

**Owner.** An Owner of the Claude organization changes the Claude Tag admin page under Organization settings › Products. That page sets access, custom instructions, the default model and where Claude Tag may operate, each per scope, along with every channel's `How Claude participates` choice. The Owner also handles the Usage page under Organization settings › Usage, which holds the organization spend limit, the per-channel limits and the per-channel spend breakdown.

**Claude Tag admin (Enterprise only).** This is a member whose custom role includes the `Claude Tag Admin` permission. Such a member can manage most of the admin page and can manage access bundles, the named sets of connections, repository grants, domains, plugins and instructions that grant Claude Tag access. Outside Enterprise, bundles are Owner-only.

**Channel manager.** On Enterprise, a channel manager can create an access bundle for their assigned channel.

**Channel member in the Claude organization.** The `Configure` link in the footer of Claude's Slack replies opens settings for that one channel: its `How Claude participates` choice, its instructions and its plugins. An Owner or a Claude Tag admin can block member edits there, and Grid-shared channels lack the link.

**Slack workspace admin.** During setup, this person installs the app and generates the pairing code, a single-use code that expires after 15 minutes, so they should be online at the same time as the Owner. A Grid org admin qualifies on Enterprise Grid, and the Slack admin may also be the Owner.